Testers of an event-planning assistant file a bug the morning after a release: the remarks such as "venue is free, checking caterers now" have vanished, although the final plans are still fine. The only change in the release was the model, now `claude-sonnet-5-6`. Switching models and losing the visible text between tool calls is one of the cases that progress updates are for. On supported models, a progress update (a short note on what Claude found and does next) arrives in a thinking block that is empty by default, so a renderer that prints only text blocks misses it. On the Messages API, set `thinking.display` to `"updates"`, send the `thinking-display-updates-2026-08-18` beta with each request, and display thinking blocks that contain text. The display setting is in beta.